`prior-auth-review-skill` in Anthropic's anthropics/healthcare repository enforces a decision policy rubric, stored in `references/rubric.md`, that determines the outcome when validation checks fail. The SKILL.md summary gives three rules. STRICT policies (provider verification, invalid codes, criteria NOT_MET) lead to automatic DENY. LENIENT policies (insufficient evidence, missing policy) lead to automatic PEND, the outcome that requests more documentation. Unclear cases fall back to PEND. The README differs, stating that in default mode the AI recommends APPROVE or PEND only and never recommends DENY.